Ngozi builds an internal tool for an insurance team. Each claim gets its own agent conversation running through Amazon Bedrock, and whenever a label was wrong or a tag was missing, she considered throwing the conversation away and starting over.

Claude Managed Agents on Amazon Bedrock, a beta API used with the header `anthropic-beta: managed-agents-2026-04-01`, has an Update Session endpoint for this. She sends `POST /anthropic/v1/sessions/{session_id}`, where `session_id` is the unique identifier of the session to change. The body accepts four optional parameters: `agent` (tools and MCP servers), `budget` (the spend ceiling), `metadata` (string key-value pairs) and `title` (a human-readable name). A body with two of them looks like this:

```json
{
  "title": "Claim 2291",
  "metadata": {"team": "claims"}
}
```

The response is a `BetaManagedAgentsBedrockSession` object describing the session, including its `id`, `status`, `title` and `metadata`.